**Getting your own columns, headings and voice without pasting them**

You can get controls documents from Claude Cowork in your team's layout by writing only "our standard format" in the prompt. Claude picks up the real columns and headings from your template for the risk and control matrix and from last year's narrative. For structure and voice, add a sample document that you like and Claude will match it. All of these files go in the working folder that Claude reads from.